**Q: Every other method in my browser driver matches its tool name, so the typing action should be a method called `type`. Correct?**

That one is the exception. In an Anthropic TypeScript SDK driver for the beta browser toolset (`browser_toolset_20260801`), the `type` member is implemented by a method named `type_`, with a trailing underscore. The member itself is still called `type`, so a `tool_use` block for it has `type` as its `name` and `'browser'` as its `toolset_name`.

On your subclass of `BetaAbstractBrowserToolset20260801`, override `type_` as a method taking `ctx` and `input`, like the other members. If `type_` is not overridden, the `type` member is sent to the API as `enabled: false`.